**The token-doctor skill in the AI Adoption plugin**

AI Adoption is a plugin in the Claude marketplace, listed at claude.com/marketplace/plugins/ai-adoption. It supplies two skills for working with a person's Claude history, named token-doctor and task-profile. This passage covers the first of them.

According to the plugin's listing, token-doctor answers a question about cost: where does the user's spend on Claude Code and Cowork go? The skill diagnoses that spend along six lines:

1. length distribution
2. marathon share
3. sub-agent fan-out
4. model mix
5. cache rebuilds
6. per-project health

The findings are written as a doctor-style report in the terminal, a format that matches the skill's name.

A second stage is optional. The token-doctor skill can fan out parallel Haiku subagents, meaning that several subagents using Haiku work at the same time, over the user's top sessions. The purpose of that stage is to produce recommendations at the level of habits. Two uses of the term "fan-out" should be kept apart here: sub-agent fan-out is one of the six things that token-doctor examines in the user's spend, while the Haiku fan-out is something token-doctor itself can do when it prepares its recommendations.